The **Client scopes** tab of the Keycloak client for a self-hosted Claude Managed Agents deployment is trimmed during realm setup so that only `basic` remains. Two of the scopes to remove, `roles` and `web-origins`, appear on the second page of the list. The administrator also opens the client's dedicated scope and turns off **Full scope allowed**. These changes are part of preparing Keycloak to accept the deployment's workload authorization grants.